**When is it safe to apply a user's thinking toggle in an agent?**

*My app has a settings switch for Claude's thinking, and users can flip it while the agent is busy calling tools. Can I apply it to the very next request?*

Hold the change until the current turn finishes. If the thinking setting changes during a tool loop, while Claude is still calling tools and receiving results, the Claude API can drop thinking for that request. It returns no error when this happens, so your error handling won't catch it, and you simply get a response without a thinking block.

Store the user's choice and apply it between turns. Also note that `thinking.type` is part of the cached prompt, so changing it within a conversation can stop cached content from matching.